**Guardrails as plain functions (Claude Agent SDK, Python)**

A guardrail, meaning a check that can reject an agent's input or output, can be an ordinary function in a Claude Agent SDK app. One runs before the loop and another runs on `ResultMessage.result`, so the rejection flow lives in your code and not a framework's. The `UserPromptSubmit` hook is available when you want the input check registered on the options. Both check functions below are application code returning a pass flag and a message.

```python
async def run_claude(msg):
    allowed, rejection = has_dollar_amount_check(msg)
    if not allowed:
        return rejection
    async with ClaudeSDKClient(options=options) as client:
        await client.query(msg)
        messages = [m async for m in client.receive_response()]
    final = messages[-1].result
    ok, override = has_decision_check(final or "")
    return final if ok else override
```